After several rounds of lookups, Amara's research server needs the model to stop calling tools and write a summary. She would rather keep the tool list in the request than strip it out for the last turn.

Her server uses Model Context Protocol (MCP) sampling, where it requests model output from the client through `sampling/createMessage`. Proposal SEP-1577 (created 2025-09-30) offers a mode for this:

```typescript
toolChoice: { mode: "none" }
```

The proposal compared two behaviours. With OpenAI, `tools: [$Foo], tool_choice: "none"` forbids any tool call, and SEP-1577 named this the preferred behaviour. With the Anthropic API, as the proposal described it, `tools: [$Foo], tool_choice: {mode: "none"}` may still call tool `Foo`. The intended meaning of `"none"` in sampling is therefore no tool calls, even with tools listed. SEP-1577 is a Final, historical record, and the current specification is authoritative.